**Will the support floor for an MCP tunnel move without warning?**

It will not: Anthropic gives notice before it raises the lowest version it supports for MCP tunnels in Claude Enterprise. That floor is expressed as a Helm chart version, and support extends both to the qualifying charts and to the images of those releases. The floor is Helm chart 3.0.0, so that chart and anything later falls inside the supported range.